The director of a nonprofit that represents tenants for free would like her staff attorneys to use Claude, but her budget is thin. The Claude for Nonprofits program is the route: qualifying legal aid clinics, public defenders, and nonprofit legal services organizations can gain access to significantly discounted pricing through it. The discount depends on qualifying. Anthropic gave its reasoning in the "Claude for the legal industry" release, saying that legal services are out of reach for many people and small businesses and that the gap is widening. It said it was working with the Free Law Project, the Justice Technology Association, and other legal aid and public service organizations to make legal services more affordable and available. Organizations interested in partnering can get in touch via the Nonprofits program.